**Fewer messages returned than the store holds**

Eighteen messages from a session whose backend contains 503 raw entries can be a correct result in the Claude Agent SDK. After auto-compaction, a summary stands in for the earlier turns, and the linked chain an agent would resume with is much shorter than the raw log. That shorter chain is what the TypeScript function `getSessionMessages({ sessionStore })` gives you. When you need everything in the `SessionStore` adapter, including metadata entries and turns from before compaction, bypass that function and call `store.load(key)` directly.